Flex is an internal platform that DoorDash built using the Claude Agent SDK and Claude models. Co-founder Andy Fang described it on Office Hours with Boris Cherny as an infrastructure investment. It provides VMs (virtual machines) in the DoorDash cloud, where people can spin up Claude sessions that are "blessed by security" and have access to the right type of tools. According to Fang, DoorDash's AI code review agent is powered on top of Flex as well.